**`enforceAvailableModels` in Claude Code's `managed-settings.json`**

`enforceAvailableModels` is a setting that matters when the `availableModels` list in Claude Code's `managed-settings.json` does not contain the default model a Claude Enterprise organization selected in Organization settings > Models. Without `enforceAvailableModels`, the Claude CLI bypasses `availableModels` and starts on the selected default model. That bypass does not happen when `enforceAvailableModels` is set.